A translator at a small game studio used the same agent nearly every day to build up localized dialogue files. In the fifth week the files and the installed tools were missing, although the agent still had the conversation.

The cause is the sandbox retention window in Claude Managed Agents (beta). The sandbox is where the agent's files and installed packages live, and its state is preserved for only 30 days after the sandbox is created. Daily use makes no difference, because activity does not extend the window. Once 30 days pass, the state is unrecoverable, and resuming the session gives a fresh sandbox. Conversation history survives until the session is deleted, which explains what the translator saw.

When a workflow depends on sandbox contents, have the agent write important artifacts, such as those dialogue files, to outputs before the 30 days end.